**Why a summary request needs an opt-in value**

Some Claude Platform capabilities are still experimental or new and have not yet become part of the standard API; a request reaches them by carrying a beta header. Summarizing a long Messages API conversation while it continues on its full history is one of these. It is offered as a beta, and only select models support it. The feature is called background compaction (or async compaction), and the header it requires is `compact-2026-09-04`. In the Anthropic Python SDK, a call to `client.beta.messages.create` supplies it through this argument:

```python
betas=["compact-2026-09-04"]
```